**Q: Heart monitoring in the clinical-trial-protocol skill. What does it specify?**

Both heart items are conditional: the skill in Anthropic's healthcare plugin (anthropics/healthcare) writes them only when the protocol requires them. For electrocardiogram monitoring, it specifies a 12-lead ECG, a stated formula for the corrected QT interval (QTc), either Fridericia or Bazett, and a defined threshold for QTc prolongation. Its example threshold is QTc >480 ms or an increase >60 ms from baseline, offered as an illustration rather than a fixed rule.

When cardiac assessments are required, the skill uses an echocardiogram or MUGA scan to measure left ventricular ejection fraction (LVEF). The protocol then defines how much LVEF decline triggers dose modification or discontinuation.